**`IClosedCaptionController::SetEvent()`**

`SetEvent(listener)` registers a caption event listener on `IClosedCaptionController`, the caption interface of the Zoom Meeting SDK for Windows. It returns an `SDKError`, which the app compares with `SDKERR_SUCCESS`. In the Zoom plugin's Windows example (anthropics/knowledge-work-plugins), the listener is a `ClosedCaptionControllerEventListener` constructed from two lambdas. The first is the transcription callback, taking the text and a `speakerId`. The second is the manual caption callback, taking the text and a `senderId`.

```cpp
g_captionListener = new ClosedCaptionControllerEventListener(
    // Transcription callback
    [](const std::wstring& text, unsigned int speakerId) {
        std::wcout << L"Speaker " << speakerId << L": " << text << std::endl;
    },
    // Caption callback
    [](const std::wstring& text, unsigned int senderId) {
        std::wcout << L"Caption: " << text << std::endl;
    }
);

SDKError err = g_captionController->SetEvent(g_captionListener);
if (err != SDKERR_SUCCESS) {
    std::cerr << "Failed to set caption listener: " << err << std::endl;
    return;
}
```